**`runRenderingContext` and the `aomhost` package**

`runRenderingContext` is the Zoom Layers API method that starts an immersive or camera rendering context for a Zoom app. It does not always succeed. The Layers API reference in the partner-built Zoom plugin of anthropics/knowledge-work-plugins lists one such case among its constraints: when the `aomhost` package needs to be downloaded, the method returns a non-success result.

```javascript
await zoomSdk.runRenderingContext({ view: 'camera' });
```